**How to Get Started with GitHub in Claude on a Team or Enterprise Plan**

Claude's GitHub integration lets Claude read files from your repositories. These steps take a member of a Team or Enterprise organization from no connection to a first question in a project, which is a workspace where several chats share the same background documents.

1. **Open the integration's page.** Go to https://claude.ai/customize/connectors/integration-github. The GitHub integration comes built into Claude, and this dedicated page manages it whether you have connected it yet or not.

2. **Connect your account.** Select **Connect** or **Add**, depending on what the page offers for GitHub.

3. **Get help if the page blocks you.** Team and Enterprise members can connect a GitHub account only while their organization has GitHub turned on. When the page fails to open, or opens without letting you connect, contact a person who manages the organization's settings. Ask that person to turn GitHub on under **Organization settings > Connectors** at https://claude.ai/admin-settings/connectors, then repeat steps 1 and 2.

4. **Open a private project.** Repository content can be added only to a project you haven't shared. In a shared one, the **GitHub** option is dimmed and reads **Only accessible from private projects**.

5. **Pick a repository.** In the project knowledge section, select **+**, then **GitHub**, and search for the repository or paste its URL.

6. **Start small.** In the file browser, choose a limited slice of the codebase at first so you can observe how Claude interprets your code. Select **Add files**.

7. **Ask about the code.** Pose a question that depends on the files you added.